**Briefing: coverage and upkeep of the funding-digest seed lists**

*What it is.* `sector-seeds.md` holds the seed companies, or starting names for a sector, used by the funding-digest skill in the partner-built S&P Global plugin of anthropics/financial-services.

*Coverage.* Technology / Software has the most sub-sectors: AI / Machine Learning, Cybersecurity, Cloud Infrastructure / DevTools, Fintech and Vertical SaaS. Healthcare / Life Sciences covers Biotech / Pharma, Digital Health and Medical Devices, while Industrials / Logistics covers Logistics / Supply Chain, Robotics / Automation and Space / Aerospace. Energy / Climate is divided into Climate Tech and Clean Energy, and Consumer into E-Commerce / Marketplace and Consumer Social / Media.

*Gaps.* The lists lean toward US-based companies, so expanding them with competitors matters especially when filtering for Europe, Asia or another region. For an unlisted niche sub-sector, Claude asks the user for 2–3 example companies.

*Upkeep.* The reference calls for a quarterly review and for always checking that seeds remain active and relevant, since companies pivot, merge or shut down. It says AI seeds change rapidly because of acquisitions and new entrants. That list consists of OpenAI, Anthropic, Databricks, Scale AI, Cohere, Hugging Face, Mistral AI, xAI, Perplexity AI, Runway ML, Together AI, Character.ai, Groq, Stability AI, Aleph Alpha and Magic AI.

*Two deliberate omissions.* Temu is not an e-commerce seed: the reference describes its parent PDD Holdings as a massive public conglomerate whose funding activity is captured via equity markets, not venture rounds. Cerebral is left out of digital health because it has faced significant regulatory issues, although it still operates, and it is included only at the user's specific request.